A freelance translator works with Claude on the same publisher's catalogue every week and is tired of explaining the house conventions from scratch each time. She wants somewhere to keep that background, along with her long reference files and the methods that worked on past jobs.

CoSens, a plugin listed in the Claude marketplace, is aimed at this. Its listing calls it "CoSens Memory and RSI" and names three uses: recalling and saving durable context, uploading documents, and reusing Recipes learned from completed work. Durable context covers lasting information such as her preferences, decisions and conventions, and Recipes is the plugin's name for what it learns from finished work for later reuse. To get the plugin, she opens the listing at claude.com/marketplace/plugins/cosens and chooses "Add to Claude".